**Q: On Linux. Claude Code refuses my network share as a working directory. The drive-letter advice in the message is for Windows. What do I do?**

Mount the share at a local path, then add that local path to Claude Code in place of the network path. The same approach applies on macOS.

Also check your settings. If the network path appears in `permissions.additionalDirectories`, delete it from whichever settings file lists it. Claude Code doesn't add network paths as working directories, so when that entry is present at startup it starts without the directory, and in an interactive session the message about it goes to the debug log.